A prompt that no user sent may reach your AI security server after the Inference hooks circuit breaker trips in a Claude Enterprise organization. Expect none in the first 3 minutes, then no more than about one per minute. Reply with a valid verdict, allow or deny, even if the server handles only files, because that reply resets the breaker. Without one the probing continues, unless someone changes an Inference hooks setting, which stops it. These prompts are Anthropic's automatic recovery test requests.